Letting an agent carry out an approved action, for example scrolling, while a session is still active is the job of the feature called remote assist. That description comes from the Remote Assist example page of the cobrowse-sdk skill. The skill belongs to the partner-built Zoom plugin, a Claude plugin for planning, building and debugging Zoom integrations, and the page is stored in the anthropics/knowledge-work-plugins repository on GitHub at `partner-built/zoom-plugin/skills/cobrowse-sdk/examples/remote-assist.md`.